The `agent` field of a deployment run, returned by the Claude API's beta Managed Agents endpoint `GET /v1/deployment_runs`, is a snapshot of the agent at the time the run fired. It contains the agent's `id`, the constant `"type": "agent"` and a numeric `version`. The reference is always fully resolved, because deployments pin both an agent and a version.

```json
{
  "id": "agent_011CZkYqphY8vELVzwCUpqiQ",
  "type": "agent",
  "version": 1
}
```